**A retry that works and a refusal that fails**

Devon wrote a nightly job that rejects stale requests for higher spending caps. After a network drop, the job resent one rejection and nothing broke. A different rejection came back with HTTP 400, and he could not see why the two behaved differently.

Both results match how Deny Spend Limit Increase Request works in the Claude API's beta organization API. The call is POST `/v1/organizations/spend_limit_increase_requests/{spend_limit_increase_request_id}/deny`. It is idempotent when the request's status is already `denied`, meaning that repeating the call on such a request is safe. A request whose status is already `approved` is another matter: trying to deny it returns 400. Devon can keep his retry logic for dropped connections, and when a 400 appears he should check whether someone approved that request first.